Which identifiers switch on file viewing and editing for Claude? The capability is provided through the Messages API, where the `tools` array lists what Claude may use. The entry needs a type that carries a version, for example `text_editor_20250728`, together with the tool's name. In JSON form:

```json
{
  "type": "text_editor_20250728",
  "name": "str_replace_based_edit_tool"
}
```

That name, `str_replace_based_edit_tool`, designates Anthropic's text editor tool, and it is also the name that appears in Claude's `tool_use` blocks.